`response` and `response_chars` are attributes of the Claude for M365 add-in's `agent.stream` span, which covers one main-conversation model call. `response` is a content attribute holding the text blocks of Claude's reply, truncated to the attribute size cap. `response_chars` accompanies it and gives the full length of the reply in characters. Both appear only when the OpenTelemetry collector is delivered by an administrator-managed settings document, such as the one Claude for Government delivers. In that case the add-in includes only the content categories that the administrator selected.